# Spot the mistake: four Anthropic Ruby SDK snippets

Each snippet misses its stated goal. In all of them, `anthropic` is an `Anthropic::Client`.

**A. Print the reply's text.**

```ruby
message = anthropic.messages.create(
  max_tokens: 1024,
  messages: [{role: "user", content: "Name a river"}],
  model: :"claude-opus-5-6"
)
puts message.content
```

**B. Show the words of a reply as they stream in.**

```ruby
stream = anthropic.messages.stream(
  max_tokens: 1024,
  messages: [{role: "user", content: "Name a river"}],
  model: :"claude-opus-5-6"
)
stream.each { |item| puts(item.type) }
```

**C. Describe a tool input whose `operator` allows only `+` or `-`.**

```ruby
class LedgerInput < Anthropic::BaseModel
  required :amount, Float
  required :operator, Float
end
```

**D. Turn retries off for every request.** One `messages.create` call has `request_options: {max_retries: 0}`, and the client was built with no arguments.

## Answers

**A.** `content` is a list of blocks. Test each block's type against the symbol `:text`, then read its text: `message.content.each { |block| puts block.text if block.type == :text }`.

**B.** The call is right: `messages.stream` uses Server-Sent Events (SSE) and offers helpers such as accumulation and SDK-specific events. The loop, however, prints item types. For text only, write `stream.text.each { |text| print(text) }`.

**C.** Inheriting from `Anthropic::BaseModel` and declaring fields with `required` is correct, but a closed set of values calls for an enum: `required :operator, Anthropic::InputSchema::EnumOf[:+, :-]`.

**D.** `request_options` affects that single call, so other requests keep the default of 2 retries. `Anthropic::Client.new(max_retries: 0)` disables them across the client.